**Q: Which teams at Prosper Global use Claude the most?**

Two teams, according to Nayid Orozco, the AI Solutions and Delivery Manager who runs the humanitarian organization's Claude deployment. One is the Community Accountability team. The other is the monitoring, evaluation, and learning team, known as MEL. Orozco named these two as the heaviest users in Anthropic's "Claude for Nonprofits" Q&A about Prosper Global's 13-team pilot. Orozco described MEL as the cornerstone for measuring the effectiveness and outcomes of Prosper Global's programs, and as core to understanding whether the organization is improving people's lives.